**Two searches compared: disabling and inconsistent combinations**

The configuration interaction audit, stage 3 of the attack-surface-analysis skill in the Claude Security plugin for Claude Code, reports two classes of finding about runtime options, and it reaches each one differently.

*Class 1, implicit disabling combinations.* Any option assignment under which a security check fails to run, or runs vacuously, starts as a candidate. Claude removes assignments that involve a self-describing disable switch for that feature and those whose joint effect is known, then works out the minimal disabling set of each one left.

*Class 2, inconsistent combinations.* Here Claude sets two lists of constraints side by side. Declared constraints are what configuration validation actually rejects, together with documented dependencies and exclusions. Required constraints come from the code: a path guarded by one option uses state that only another option initializes, a feature routes through a subsystem that another option disables, or code switched off by one option stays reachable because a different option controls dispatch. A finding is an assignment that the code needs excluded but the program accepts with no error, warning or documented description. Its traced consequence sets its label: an enabled feature unusable while its code is reachable, attack surface left reachable, an undefined winner between mutually exclusive features, or a security feature implicitly disabled, which is reported under class 1.

*What they share.* In both searches a rejected, warned or documented combination is known; it is recorded as covered and is not a finding. Both also demand the same proof, never an inference from names, docs or configuration intent: exact option names and values with their source layer, the connecting code verbatim with file:line, a trace from load through normalization to the decision point, loader and validator code proving acceptance without error, warning or documented description, and the minimal change from the default configuration.